An online bookshop runs two batch jobs through one kind of agent setup: a rough nightly tagging of new titles, and an occasional audit of publisher royalty statements. The developer must decide whether both deserve a double check.

Both jobs use dynamic workflows in Claude Managed Agents (beta), where an agent writes a workflow and starts a run of many agents. Reading items in parallel and combining the results brings speed and coverage. Quality rises when a second agent reviews every item, which the system prompt can request.

That review adds roughly one more agent per item, and every agent in a run uses tokens. For the nightly tagging, which the shop wants cheap and fast, the review line should stay out of the prompt. For the royalty audit, where a miss is costly, the prompt should ask a second agent to review each statement.